Removing and re-adding a connector is the way to move it to a provider's new endpoint in Claude. First remove the existing connector, which still uses the URL it was installed with. Then add it again from the Connectors Directory, the catalog of MCP servers for Claude products. Claude asks you to authenticate with the service once more. Skipping the removal leaves you with two connections, one on each endpoint.